**Q: My understanding is that a PostToolUse hook can only rewrite output from MCP tools. I want to trim a non-MCP tool's output before Claude sees it. Am I out of luck in Python?**

That limit no longer applies. Version 0.1.74 of the Claude Agent SDK for Python added `updatedToolOutput` to `PostToolUseHookSpecificOutput`, the output type for post-tool hooks. With it, a hook can replace any tool's output before that output reaches the model, not just the output of MCP tools.

For your case, have the PostToolUse hook produce the trimmed version and supply it as `updatedToolOutput`. The model then receives your replacement in place of the tool's original output. You need SDK version 0.1.74 or later.